# Decision Guide: Which Claude Approach Fits Your Course Materials?

**Do you have handwritten equations that need typesetting?**
Follow the Claude Academy use case "Create custom course materials," written for educators who want formatted LaTeX documents from their notes without typesetting them manually. LaTeX is the markup language for mathematical documents. Claude reads visual content such as photographed notes and converts the notation into proper LaTeX syntax, so your attention can stay on pedagogy rather than on commands and box formatting.

**How will the files reach Claude?**
Either method works in a Claude app chat. If you prefer to browse for a file, use the (+) button in the chat bar. Otherwise, drag and drop the file into the chat box area.

**One chapter or several?**
For a single chapter, you can keep refining within the same conversation. For several chapters, create a Project, a feature that maintains context across conversations. Claude then keeps track of your formatting standards, color choices, theorem numbering scheme and visual preferences from one chapter to the next.

**Do students need practice as well as reading?**
Ask Claude for a matching problem set. It can arrange exercises by difficulty and include appropriate scaffolding or solution frameworks. One such request is a separate homework document with 15 integration by parts problems, whose solution templates show how u and dv are selected while the integration steps are left blank for students to complete.